Every Friday, the lead developer of a real-estate listing writer decides whether the week's changes go live. The product uses Claude to draft property descriptions, and her only evidence is a demo script that prints five outputs with no scores. She needs a test solid enough to support a yes or no on shipping.

That is the bar set for `/claude-api build-eval`, a command of the `claude-api` skill: the eval it builds should be one that could be used to make deploy decisions. An eval here means input examples, a way to run the app on each, and a way to grade each output. During the interview Claude asks her to approve both the inputs and the grading method, so she reviews each with her Friday decision in mind before giving a clear yes.